**Should I clean up Managed Agents sessions when a run ends?**

*Habit from other systems: I tear everything down in a `finally` block. Is there any reason to keep a finished session around?*

Yes, there is a good one. In Claude Managed Agents, a session left in place after a run serves as your debugging record in the Console session viewer. If a run produces an odd result, that session is what you open to investigate.

Automatic teardown can cost you that record, because deleting a session is permanent. Archiving cannot be reversed either: it makes the session read-only, and no unarchive exists. Leave finished sessions where they are by default, and make archiving or deleting a deliberate choice for specific sessions instead of a routine final step.